**Related skills of `build-zoom-rest-api-app`**

`build-zoom-rest-api-app`, the Zoom REST API reference skill in the partner-built Zoom plugin of anthropics/knowledge-work-plugins, lists four related skills and says when to use each one. `zoom-oauth` is for implementing OAuth flows and token management. `zoom-webhooks` handles deep webhook implementation and the event catalog. `zoom-websockets` covers WebSocket event streaming, and `zoom-general` is the one for cross-product patterns and community repos.